**Q: `metadata_only`: what exactly ends up in the spans?**

Metadata only (`metadata_only` in the Anthropic SDK) is the default content mode for OpenTelemetry tracing on the Claude API. A content mode decides whether spans carry model prompts and responses, and this one leaves both out.

Spans still include:

- identifiers
- timing
- status
- token counts
- text that you choose, such as the names and descriptions of your agents and tools and the names of your MCP servers

The last item is easy to overlook. A tool description that you wrote can appear in your observability platform even though the conversation doesn't. Prompts and responses need the other mode, Full content (`content` in the SDK).